**Making a marketplace plugin start disabled in Claude Code**

A Claude Code plugin from a marketplace starts enabled by default when the user has made no choice for it in `enabledPlugins`. A maintainer who prefers it to start off can say so in the plugin's entry in `marketplace.json`, and that choice overrides whatever the plugin's `plugin.json` says for the same field. The boolean that controls this is `defaultEnabled`, which is `true` unless set otherwise:

```json
"defaultEnabled": false
```